All morning a Ruby flashcard generator produced cards with Claude. Later, without any code change, every request began failing with an authentication error. The developer never set an API key for this project; he had signed in from the terminal with `ant auth login`.

That sign-in explains the symptom. `ant auth login` stores an access token, and the token expires. The Anthropic Ruby SDK does not renew it, so once it lapses, requests fail with an authentication error.

Renewal happens on the command line:

```bash
ant auth print-credentials --access-token > /dev/null
```

This renews the token if it has expired or expires within 2 minutes, then saves the new one. The SDK reads it on the next request. Should the command warn that renewal failed, he runs `ant auth login` again.